**How Zoom Phone scope names are built, using devices as the example**

The Zoom plugin in Anthropic's knowledge-work-plugins repository on GitHub (folder `partner-built/zoom-plugin`) has an OAuth skill with a reference file, `granular-scopes.md`. The file takes its content from Zoom's developer docs and pairs Zoom API endpoints with granular OAuth scopes, the permission strings listed for each endpoint.

Zoom Phone scopes in that file follow the pattern `phone:<action>:<resource>:<level>`. The action is one of read, write, update or delete. The resource names the thing being acted on. The level is the suffix, and every endpoint under Phone Devices, Phone Numbers, Phone Plans, Phone Roles and Private Directory is listed with both an `:admin` and a `:master` variant.

The `device` resource shows all four actions. Adding a device uses `phone:write:device`, getting device details uses `phone:read:device`, updating a device uses `phone:update:device`, and deleting one uses `phone:delete:device`. With the level attached, the delete scope reads `phone:delete:device:admin` or `phone:delete:device:master`.

Listing has a resource name of its own. The List devices endpoint uses `phone:read:list_devices:admin` or `phone:read:list_devices:master`, and the List Smartphones endpoint uses exactly the same pair.

Three maintenance operations also have their own resources. Rebooting a desk phone is a write action, `phone:write:reboot_device`. Syncing deskphones is a write action too, `phone:write:sync_device`. Changing a device's provision template is an update action, `phone:update:device_provision_template`. Each of the three takes either the `:admin` or the `:master` suffix.